`output-300k-2026-03-24` is a beta header for the Message Batches API of the Claude Platform. With it, Claude Opus 4.6 can produce up to 300K output tokens, compared with 128K on the synchronous Messages API. The header also works for Claude Opus 5.5, Claude Opus 5, Claude Sonnet 5.5, Claude Sonnet 5, Claude Haiku 5.5, Claude Opus 4.8, Claude Opus 4.7 and Claude Sonnet 4.6.